**Why a plugin shows up in VS Code but not at claude.ai/code**

A Claude Code plugin installed from the terminal can appear in the VS Code extension and in the desktop app's local sessions on the same computer, yet be absent from a browser session at claude.ai/code. The three local surfaces share their settings files. The browser session is a cloud session, and cloud sessions do not load plugins from local settings. The sharing among the local three, which works from whichever one you installed in, applies to plugins installed at user scope.